**Where a design's starting point comes from in Claude Design**

Every design begins from some set of defaults. In Claude Design, Anthropic's beta tool for producing visual work with Claude, those defaults can come from Claude or from the user. Nate Parrott, an Anthropic product designer, observed in a July 24, 2026 article that Claude, given no direction, chooses one of its favorite aesthetics. Several of his recommendations replace that choice with the user's own.

The lightest remedy works one request at a time. The user specifies fonts and colors, provides a moodboard (images gathered for inspiration), or has Claude brainstorm font-and-color pairings and iterates until a pairing feels right.

Recurring work calls for something lasting, a design system. Claude generates one by analyzing brand files and assets, among them logos, slide decks, screenshots and typography specs, delivered as raw uploads, design files, or a GitHub repo. Later artifacts are built with those components, and Claude compares its output with the system and fixes it before the user sees anything. A user may keep several systems. On larger teams, an admin can approve one as the standard and lock down edits.

The conversation itself is a further source of direction. When someone asks for a design partway through talking with Claude, the files and analysis already in that conversation become building material, and Claude references the person's memory, projects, and skills. Where a design depends on outside information, connectors and web search are available too.